Claude for Microsoft 365 Install, the Claude marketplace plugin that provisions direct cloud access for the Claude Office add-in, includes six slash commands:

```
/access-policies
/bootstrap
/consent
/debug
/entra-app
/export-data
```

Among them, `/access-policies` builds the value that allows or denies add-in features, `/bootstrap` builds the bootstrap endpoint, `/consent` provides Azure admin consent URLs, `/debug` diagnoses deployment issues, and `/export-data` exports a copy of a user's add-in data.